**Readiness memo: may our research preview MCP tunnel start migrating?**

To: platform team
Subject: Claude Enterprise MCP tunnel, status of the four checks

Our research preview tunnel in claude.ai continues to work, so we can finish the checks without an outage. All four come before we follow any migration path.

**Check 1, access to MCP tunnels: passed.** Taking part in the research preview grants nothing here, because that access does not carry over. An organization with access sees a **Beta** badge or a **Beta token** on the tunnel's page in **Organization settings > Tunnels**. Ours shows a **Beta token**. With neither, we would have had to ask our Anthropic account team for access.

**Check 2, Tunnels API key: open.** We installed with such a key through Helm, which writes the key into its release history Secrets. It can be recovered from the cluster for as long as it is not revoked. An Owner or the Primary Owner has to revoke it before we start, by clicking **Manage keys** under **Tunnels API** in **Organization settings > Tunnels**. The same request goes out after every later use of such a key.

**Check 3, IP allowlist: open.** The allowlist places no limit on where a research preview tunnel's token works. It does apply to connect tokens, so any install of ours that uses a connect token needs an entry, and we have not added one yet.

**Check 4, Beta token: noted.** Our install is on release 3.0.0, upgraded from an alpha release. On release 3.0.0 or later the Beta token must not be rotated for an upgrade, since rotation disconnects the tunnel clients that use it. The rotation ticket has been taken out of the upgrade plan.

**Decision:** hold until checks 2 and 3 are closed.